**`action` on `parent_organization_centralized_management_organization_updated`**

In the Claude Compliance API feed (`GET /v1/compliance/activities`), this activity tracks an organization's approval of its parent organization's Centralized Management setup, and `action` states how that approval changed. The field takes one of six values:

- `approval_withdrawn`
- `approved`
- `force_included`
- `joined`
- `reminder_sent`
- `unspecified`

Code that branches on `action` should account for all six, including `unspecified`.